`body` on Claude Code's `claude_code.api_request_body` OpenTelemetry event holds the JSON-serialized Messages API request parameters, such as the system prompt, messages and tools. It is emitted only in inline mode:

```bash
export OTEL_LOG_RAW_API_BODIES=1
```

The value is truncated at the content limit, 60 KB by default, and extended-thinking content in prior assistant turns is redacted. `body_truncated` is `"true"` when that truncation occurred. It is absent when nothing was truncated and in file mode (`OTEL_LOG_RAW_API_BODIES=file:<dir>`).